`lessons.md` is a file that the `oncall-setup` skill in Anthropic's oncall-kit has Claude seed during Phase 1 (Mine), the phase that drafts triage playbooks from a team's incident history. It is built from `templates/lessons.md`. Claude adds one entry per distinct resolved incident, newest first, using the entry formats the template defines: incident, investigation and GOTCHA. Claude also writes the file's opening Status banner.